# Missing `origin/*` refs or a detached HEAD in a self-hosted session

If a script running in a Claude Code self-hosted session (public beta for Team and Enterprise) finds `FETCH_HEAD` but no `origin/*` refs, it is seeing the runner's normal state. A detached HEAD points to something else: by default the session begins on its outcome branch, which the runner makes after checking out the code, so HEAD can end up detached when a custom setup omits that step. Remote-tracking `origin/*` refs appear with clone-based checkouts, whereas the runner's default method, which produces only `FETCH_HEAD`, is init+fetch.